**Q: When does a drug get stopped for good in protocols from Anthropic's clinical-trial-protocol skill?**

The skill, a Claude Code skill in the anthropics/healthcare repository, lists five permanent discontinuation criteria for Section 6.2 (Dose Modifications) of the protocol:

1. Grade 4 toxicity recurs after a dose reduction.
2. The participant cannot tolerate the lowest dose level.
3. A specific life-threatening toxicity occurs; the protocol must list which ones.
4. Toxicity fails to resolve within the maximum hold period, the longest time that dosing may be paused.
5. The participant or the investigator decides to stop.

These criteria appear only when the intervention requires dose modifications. The skill's output is a preliminary protocol and is not medical, legal or regulatory advice.